`slack_workspace_claim_revoked` is a Claude Compliance API activity type, with object `SlackWorkspaceClaimRevoked`, in the `GET /v1/compliance/activities` feed. It records that a Slack workspace or a Slack Enterprise Grid organization was disconnected from the organization for Claude in Slack. The required `slack_team_id` string holds a Slack team id when `scope` is `workspace` and an Enterprise Grid org id when `scope` is `enterprise_grid`. Rely on `scope`, which is optional and nullable, to tell them apart. The id's prefix is never a safe guide, because legacy workspaces exist with E-prefixed team ids.